**Python exceptions in MCP tools**

Ordinary Python exceptions such as `ValueError` handle errors in tools built with version 1 of the Model Context Protocol (MCP) Python SDK. A tool function checks its input and raises an exception when the request can't be served. A document tool that keeps its content in a dictionary named `docs` catches requests for non-existent documents like this:

```python
if doc_id not in docs:
    raise ValueError(f"Doc with id {doc_id} not found")
```

The message includes the ID that was requested.